**Where to get the ID that Claude Code's `--resume` needs**

Continuing a particular Claude Code conversation by ID means first knowing that ID. In non-interactive mode (`claude -p`), you obtain it by asking for JSON: add `--output-format json` to the call that begins the conversation. Among the fields in the resulting JSON is the one you need, named `session_id`. Read it out, for instance with `jq -r '.session_id'`, and use it as the argument to `--resume`.